**The `shared` block of `differentiation.json`**

The `shared` block is the part of `differentiation.json` that Anthropic's k12-lesson-differentiation skill has Claude write first. Its required identity fields are `subject`, `grade`, `standard_code` and `standard_text`, with the standard given verbatim, and `duration` is optional.

```
shared:
  subject, grade, standard_code, standard_text        (required identity)
  duration?
```

The block also holds each tier task under its own key (`t1`, `t2`, …), the exit ticket as `exit_ticket`, and composed blocks for vocabulary, sentence supports and misconceptions.